The `notifications` field inside `notifications/subscriptions/acknowledged` reports what a Model Context Protocol (MCP) server agreed to honor. In specification version 2026-07-28, the client requests event types through the filter in its `subscriptions/listen` request, and this field in the server's acknowledgment reflects the accepted subset of that filter. Notification types that the server does not support are omitted. The client SHOULD check the acknowledged filter against its request and handle any unsupported types gracefully.